**Can I read the `action` field of an enforcement action to show customers how to fix their restriction?**

You'll have nothing to show. That field describes what the end customer can do to clear the action, and it's always `null`. It appears in each entry of `enforcement_actions`, the array of open restrictions and bans on a Claude Platform user profile, which is empty when none are open:

```json
{
  "type": "restriction",
  "id": "enac_011CZkZEq4TnWb7xLfRgPm2v",
  "reason": "fraud_or_abuse",
  "action": null,
  "opened_at": "2026-10-02T19:30:00Z",
  "expires_at": null
}
```

`type` is `restriction` or `ban`, and `id` starts with `enac_`. `reason` says why Anthropic opened the action, and `opened_at` says when. `expires_at` is when the action ends by itself, with `null` meaning it has no end date.